Interactive callers and declarative apply loops are advised to update Claude Managed Agents (beta) agents differently. For an interactive caller, the recommended default is a guarded update, which returns a 409 error if the agent has changed since it was read. A loop that owns the agent, such as a CI job that syncs checked-in agent definitions, is suited to an update that applies unconditionally. The switch between the two is the optional `version` field: include it for the guarded form and leave it out for the unconditional one.